**Q: I've been going through the Omni Analytics plugin for Claude and I've got a handle on the query, app and dashboard tools. What else is in there? Anything about context files, skills or usage?**

Five more tools close out the Omni Analytics plugin's list of 24: `listContextFiles`, `getContextFile`, `listSkills`, `listLlms` and `queryUsageAnalytics`. Two of them carry context files in their names (`listContextFiles` and `getContextFile`), one names skills (`listSkills`), one names LLMs (`listLlms`), and the final entry, `queryUsageAnalytics`, names usage analytics. On the plugin's Claude marketplace page they follow the three dashboard download tools, the last of which is `fetchDashboardDownload`.